**`claude_security_finding_updated` and `claude_security_finding_deleted`**

In the Compliance API activity feed (`GET /v1/compliance/activities`), `claude_security_finding_updated` records that a Claude Security finding was resolved or reopened. The change can come from a user or from an automated Claude Security process; in the second case the actor is a system actor whose `service` field names the process. `claude_security_finding_deleted` records something different: a user permanently deleted a Claude Security finding.